**Minimum fields for an SSO issuer entry on self-hosted Claude Managed Agents?**

Three fields are marked required in each `auth.issuers` entry: `name`, `issuer_url` and `audiences`. None has a default. The entry also needs `roles`, `default_role`, or both, to give callers a role.

```yaml
auth:
  issuers:
    - name: staff-idp
      issuer_url: https://id.example.com
      audiences: [agents-platform]
      roles:
        - group: engineering
          role: developer
```

`issuer_url` is the issuer's URL exactly as it appears in the tokens' `iss` claim, and `audiences` holds the values allowed in the `aud` claim. `name` serves two purposes. It labels the issuer in log lines, and the server stores it as part of the creator of each resource, so `staff-idp` would appear in both places.